A data engineer named Tomás tries a new document-search setup every week, and his scores survive only as screenshots of notebook output. He wants each experiment's totals in a file that a script can read.

The Python notebook in the Claude Cookbook's "Retrieval augmented generation" guide (July 2, 2024) shows a pattern he can copy. After evaluating Level 2, called Summary Indexing because chunk summaries are embedded along with headings and text, it saves the aggregate metrics as JSON:

```python
with open("evaluation/json_results/evaluation_results_level_two.json", "w") as f:
    json.dump(
        {
            "name": "Summary Indexing",
            "average_precision": avg_precision,
            "average_recall": avg_recall,
            "average_f1": f1,
            "average_mrr": avg_mrr,
            "end_to_end_accuracy": e2e_accuracy,
        },
        f,
        indent=2,
    )
```

The `name` key labels the approach. Four keys describe retrieval quality: precision, recall, F1 and mean reciprocal rank (MRR). The last, `end_to_end_accuracy`, covers the correctness of the final answers. The `indent=2` argument keeps the file readable for people too.